**My plugin inventory cache only refreshes rows whose `updated_at` is newer than the last run. Now it shows stale installation preferences. What am I missing?**

Your cache can't see changes made at the marketplace level. When someone changes a marketplace's default installation setting through the Claude Enterprise Plugins API, every plugin that lacks its own organization-wide setting starts reporting the new value as its `organization_installation_preference`. Yet no plugin's `updated_at` is altered.

Per-plugin events won't help either, because none are recorded. The whole change is captured as one `marketplace_updated` event. Treat that event as the signal to reread the plugins in that marketplace, or compare the marketplace's `default_installation_preference` with the value you stored on the previous run.